Sensors in a greenhouse report temperature and humidity every few minutes, but the grower asks Claude for advice far less often. The developer wants the readings in the conversation without triggering a reply for each one, and currently buffers them in a separate queue.

With the SDK helper for message threads, a Claude API beta (header `message-threads-2026-08-12`) that holds the conversation on the server and sends only new messages each turn, the queue is unnecessary. The append method adds messages to the thread and makes no request:

- Python, TypeScript, Java, Ruby: `thread.append(...)`
- C#, Go: `thread.Append(...)`
- PHP: `$thread->append(...)`

The readings stay staged until the grower's next question is sent. They also survive a refusal. The helper takes back the messages given to the refused call, but appended ones stay staged and go out in a new create request on the next turn.